**My Claude Code plugin keeps a `SKILL.md` and a `CLAUDE.md` at its top level. Validation passed, so both files are fine, right? It did print a warning about `CLAUDE.md`, though.**

A pass says nothing about the contents of either file, because a validation run doesn't read them. When you run `claude plugin validate` against a plugin directory, Claude Code doesn't check a `SKILL.md` at the plugin root.

```bash
claude plugin validate ./my-plugin
```

The warning you saw is expected as well: in a plugin run, Claude Code warns about a `CLAUDE.md` at the plugin root. Keep that in mind if you add `--strict`, since that flag treats warnings as errors and makes them fail the run.